**Q: For job costing, I gather Anthropic's Small Business plugin has Claude allocate unloaded wages until I supply my own burden rate. Accurate?**

Yes. The payroll-prep skill tells Claude not to allocate labor to jobs with an invented or standard burden rate, the loading applied on top of raw wages, merely so job costs look complete. Every job margin in the business inherits that number. The skill's example is a guessed 22% loading, which makes all the margins wrong in the same direction, "the hardest kind of error to notice." Claude is instead told to allocate raw wages, label them as raw, ask the owner for their burden rate once, and then remember it.